**What `page.autoPager()` does with a synchronous batch list in the Anthropic Java SDK**

`page.autoPager()` iterates over all results of a paginated Claude API list and fetches additional pages as they are needed. With the synchronous client of the Anthropic Java SDK, its result can be processed as an `Iterable` or as a Stream.

```java
BatchListPage page = client.messages().batches().list();

for (MessageBatch batch : page.autoPager()) {
    IO.println(batch);
}

page.autoPager()
    .stream()
    .limit(50)
    .forEach(batch -> IO.println(batch));
```

`IO.println` follows JDK 25 style; on earlier JDKs, `System.out.println` replaces it.